**Allow tool call?** is the prompt that replaces the input line in the terminal view of `ant beta:sessions connect` when a tool call in a Claude Managed Agents session is waiting for approval. That happens under `always_ask`, or under `auto` with no determination. The prompt has three choices: **Yes**, **No**, and **No, and tell the agent why**. The `ant` CLI sends the answer as a `user.tool_confirmation` event, and a typed reason travels as `deny_message`.